**What's the knob for making Claude think harder or lighter once there's no token budget? And how do I know where to set it?**

The knob is `output_config.effort`. The Claude API's two thinking modes control depth differently: extended thinking takes `budget_tokens` inside the `thinking` object, and adaptive thinking takes an effort level in `output_config`. A Python SDK call to Claude Sonnet 4.6, for example, passes `thinking={"type": "adaptive"}` together with `output_config={"effort": "high"}`.

For the value, begin with the effort level recommended for your model, listed under Recommended effort levels on the Effort page. Then run your own evaluations at different levels and keep the one that performs best for your workload. Don't translate the old budget into a level; let the evaluation results decide.